**Conditional fields: `connection_id`, `refresh_token`, `refresh_token_expires_in`**

`connection_id`, `refresh_token`, and `refresh_token_expires_in` don't appear in every token response of a Claude Platform OAuth (beta) `billing:attribution` connection.

| Field | Present when |
| --- | --- |
| `connection_id` (such as `ocon_01HV9Z`) | The grant is `authorization_code` |
| `refresh_token` | The customer approved `offline_access` |
| `refresh_token_expires_in` | A `refresh_token` is present |

Four other fields arrive on both the code exchange and the refresh: `access_token`, `token_type` with the value `Bearer`, `expires_in` in seconds up to `3600`, and `scope`.